A real estate agent shut down his Claude Code session on Friday and restarts it on Monday. His worry is that the assistant will be handed every text from the weekend as if each had just arrived. The iMessage plugin for Claude Code does not replay old messages on restart.

The plugin finds inbound messages by polling `chat.db`, the Messages database on the Mac, once a second for rows where `ROWID > watermark`. The watermark is the row number above which a message counts as new. At boot it initializes to `MAX(ROWID)`, the highest row already in the database, so the weekend's texts sit at or below it. Messages arriving after the restart are picked up by the polling. The older texts remain reachable through history, which queries `chat.db` directly and covers the full record.